A DevOps contractor is listing the outbound destinations for a new virtual machine that will carry Claude's traffic for a client's Slack workspace. He has written down only the Anthropic API and wonders whether installation and updates need anything else.

The machine will run Claude Tag's self-hosted Agent Proxy, a public beta proxy for sessions in a self-hosted environment. The proxy has its own Claude Code, which on a VM and in Kubernetes downloads the proxy's binary from the Anthropic API. On a VM, that Claude Code is itself installed and updated from `claude.ai` and `downloads.claude.ai`, so both hosts belong on his list. The proxy's `doctor` command also checks that it can reach `downloads.claude.ai`. These connections are separate from the running proxy, which calls no Anthropic address for itself other than the Anthropic API.